**I can't find a type to cast to for permission errors from Claude in my Swift app. How should I lay out my `do`/`catch`?**

The type isn't public. The Claude for Foundation Models Swift package (beta) maps only some API errors to Apple's `LanguageModelError`. Others, such as a permission error or an invalid request, come through as a type the package doesn't expose. A general `catch` receives them, and `localizedDescription` holds the API's message.

Put the specific cases first and the general one last:

```swift
do {
  let response = try await session.respond(to: prompt)
  print(response.content)
} catch ClaudeError.missingCredential {
  // Prompt for a Developer API key.
} catch let error as LanguageModelError {
  // Rate limits, timeouts, guardrails, `.contextSizeExceeded`, decoding.
} catch {
  // Other `ClaudeError` cases, other API errors, and transport errors.
  print(error.localizedDescription)
}
```